# From YUV buffer to painted widget in the Zoom Qt example

In the Linux Qt example of the Zoom plugin's SDK wrappers guide (`anthropics/knowledge-work-plugins`), video work is split across classes. `QtPreviewVideoHandler` deals with self video and `QtRemoteVideoHandler` with remote video; `QtVideoRenderer` converts YUV to RGB and `QtVideoWidget` displays the result. `QtMainWindow` is the main window, and `zoom_v-sdk_linux_bot_qt.cpp` is the entry point.

Conversion happens in `convertYUV420ToRGB`, which takes a byte pointer, a width and a height and returns a `QImage::Format_RGB888` image. Its input is planar: brightness (Y) comes first, followed by two color planes (U and V).

```cpp
const unsigned char* yPlane = yuvData;
const unsigned char* uPlane = yuvData + width * height;
const unsigned char* vPlane = uPlane + (width * height / 4);
```

For each pixel, Y is read at `y * width + x`. U and V are read at `(y / 2) * (width / 2) + (x / 2)` and each is reduced by 128. The ITU-R BT.601 equations then give R = Y + 1.402·V, G = Y − 0.344·U − 0.714·V and B = Y + 1.772·U. `qBound` keeps every channel within 0–255 before `image.setPixel(x, y, qRgb(R, G, B))` writes it.

Display belongs to `QtVideoWidget`, a `QWidget` subclass declared with `Q_OBJECT`. It keeps the newest image in `QImage m_currentFrame`, protected by a `QMutex`. A call to `updateFrame(const QImage& frame)` takes a `QMutexLocker`, saves the image and requests a repaint with `update()`.

`paintEvent` locks the same mutex. If the frame is not null, it is resized with `scaled(size(), Qt::KeepAspectRatio, Qt::SmoothTransformation)`, placed at `(width() - scaled.width()) / 2` horizontally and `(height() - scaled.height()) / 2` vertically, and drawn with `QPainter::drawImage`.